**Taking a workspace off a federation rule in Python**

Detaching a workspace from a federation rule needs two IDs, and their order in the Anthropic Python SDK differs from their order in the URL. The path of the DELETE request, /v1/organizations/federation_rules/{federation_rule_id}/workspaces/{workspace_id}, names the rule first. The Python call puts the workspace ID first and accepts the rule ID only as the keyword argument `federation_rule_id`. The result is a `WorkspaceRemoveResponse`. This beta method is `remove` on `client.beta.organization.federation.rules.workspaces`.

```python
workspaces = client.beta.organization.federation.rules.workspaces
result = workspaces.remove(workspace_id, federation_rule_id=federation_rule_id)
```